With only four documents on her laptop, a second-year transfer student named Hana wonders whether she has enough to set up her new study tool. She is about to run `/law-student:cold-start-interview`, the first-run interview and materials intake of the Law Student Plugin in Anthropic's claude-for-legal repository. The plugin's README sets a target of ten to twenty items. It asks students to bring past outlines, graded essays, old exams (especially from the same professor), sets of MBE bar exam questions, syllabi and papers. Below that target, the practice profile is flagged `LIMITED DATA`, and downstream skills, meaning the ones used after the interview, will be thinner until more is added. With four items Hana would get the flag. She can gather more syllabi and old exams beforehand, or start now and add material later.